**Q: Fast mode is out of preview now, right? Planning to strip `fast-mode-2026-02-01` from the shared client. We call Opus 5.5, Opus 5, and Opus 4.8.**

Don't remove it everywhere. The October 15, 2026 change took fast mode out of research preview for Claude Opus 5.5 only. For Claude Opus 5 and Claude Opus 4.8, fast mode remains in research preview, and fast mode requests to those two models still need the `fast-mode-2026-02-01` beta header.

You have two workable options on the Claude API. Leave the header on fast mode requests to all three models, since Claude Opus 5.5 requests that include it continue to work. Or make it conditional, omitting it for Claude Opus 5.5 and sending it for Claude Opus 5 and Claude Opus 4.8.